**2,047, 512, 16 and 256: which limit belongs to which field**

Four numbers bound what can be stored when a Claude Managed Agents agent is set up to call an MCP server under its own identity. The 256-character maximum applies to the account identifier, `aud_tenant`. Both 16 values and 512 characters apply to the list of OAuth scopes, `scope`. The largest figure, 2,047 characters, covers the server address, `mcp_server_url`. All three fields sit in the `auth` object of a `wag` credential, which is how workload authorization grants, a beta feature, are configured.